**Setup errors while deploying a corrected MCP tunnel value**

A setup error is a failure of the setup component on a Claude Enterprise MCP tunnel install. It can appear when you deploy a corrected domain or ID, if setup issues the server certificate. Correct the error, then repeat whatever started setup: the `helm upgrade` command on Helm, the setup command on Docker Compose, or the sync on Argo CD. Helm installs can't start new pods after the stored domain is removed until a setup run passes.